A book club app keeps a Python list of member questions about this month's epic poem. Its developer was about to join them all into one giant prompt and split the reply apart afterward.

The Message Batches API gives each question its own asynchronous request. Anthropic's Python example with prompt caching builds one `Request` per question through `enumerate`:

```python
import anthropic
from anthropic.types.message_create_params import MessageCreateParamsNonStreaming
from anthropic.types.messages.batch_create_params import Request

client = anthropic.Anthropic()

shared_system = [
    {"type": "text", "text": "You are a literary analyst."},
    {"type": "text", "text": large_document_text, "cache_control": {"type": "ephemeral"}}
]

message_batch = client.messages.batches.create(
    requests=[
        Request(
            custom_id=f"analysis-{i}",
            params=MessageCreateParamsNonStreaming(
                model="claude-opus-5-6",
                max_tokens=16000,
                system=shared_system,
                messages=[{"role": "user", "content": question}]
            )
        )
        for i, question in enumerate(questions)
    ]
)
```

The poem goes in `large_document_text`. Every request names Claude Opus 5.6 (`claude-opus-5-6`), allows 16000 output tokens, reuses `shared_system`, and sends its question as the only user message. The index makes IDs such as `analysis-0`, which lead back to the member's question.